**Q: Just checking: the OAuth refresh token on an Anthropic vault credential stays out of Terraform state, and I have to bump a version number to push a new one?**

That's right on both counts. In the Anthropic Terraform provider's `anthropic_beta_vault_credential` resource, `auth.mcp_oauth.refresh.refresh_token_wo` is the refresh token that the API uses to get a new access token when the current one expires. It is sensitive and write-only, so Terraform never stores it and cannot detect a change. To send a new value to the API in place, also change the number in `refresh_token_wo_version`.

```terraform
refresh_token_wo         = "new-refresh-token"
refresh_token_wo_version = 2 # was 1
```